Marisol, a junior developer at a real estate firm, has been asked to add Zoom's ready-made video screens to a React app. She needs to know which packages to add and whether her React version will work.

The `ui-toolkit/web` skill in the partner-built Zoom plugin (anthropics/knowledge-work-plugins repository) installs the Zoom Video SDK UI Toolkit, a prebuilt web video interface, with two commands:

```bash
npm install @zoom/videosdk-zoom-ui-toolkit jsrsasign
npm install -D @types/jsrsasign
```

The first adds the toolkit and `jsrsasign`, which the skill's server example uses to sign tokens. The second adds its types as a development dependency.

The skill gives no single answer on React versions, because React support depends on the UI Toolkit version. It advises checking the peer dependencies (the companion package versions a package declares) of the installed version, and notes that React 18 is commonly required. Marisol should compare that requirement with her app's React version.